**Q: Claude Desktop refused my server's key, and terminal ssh also prints a big warning that the host key has changed. How do I clear out the old key?**

Verify the new key before you remove anything. Compare the fingerprint in the warning with the fingerprint of the machine that `ssh` names. If they differ, or you can't check, don't connect.

Only if they match, remove the old entry:

1. Find the text `Offending <type> key in <file>:<line>` in the warning. It gives the file and the line number of the saved key.
2. Open that file in a text editor and delete that line.
3. Run `ssh` again.

When `ssh` accepts the key that you checked, try the connection again in Claude Desktop.